Nearly 50% more edits per export, together with an export rate 8.6% (about 9%) higher, separated agent users from non-agent users in figures reported by Descript, the video editing company. The customer case study that published the numbers took them as a sign that the creative process was becoming deeper and was not being replaced. The agent in question is Underlord, which Descript built on Claude.